"Show the work" is the second perceived-latency technique in Anthropic's guide to the anatomy of effective commerce agents. While the agent gathers context, the interface renders a short plain-language progress line for each step, for example "finding hotels near the water." The line can come from a tool's existing arguments, such as the query for a product search, or from an added `user_facing_message` parameter that prompts the model to write it. The guide compares two harnesses running the same agent, tools and prompt: total time is about the same, but the moment the user first sees something is quite different.